A librarian has a set of abstracts that staff wrote by hand and would like to judge automatically generated summaries against them. A volunteer developer shows him `rouge_eval.py`, a script in the summarization evaluation of Anthropic's claude-cookbooks repository.

This script implements the ROUGE score, whose name stands for Recall-Oriented Understudy for Gisting Evaluation. ROUGE assesses the quality of summarization by comparing it to reference summaries, which is the role that hand-written abstracts like his would play. `rouge_eval.py` is one of three custom evaluations that the suite adds to the Promptfoo evaluation tool. Before running the suite, the developer installs the Python dependencies that the custom evaluations need to work properly:

```
pip install nltk rouge-score
```